**A template's own `workspace` volume in the `cma-dispatcher` preflight**

A SandboxTemplate may define its own `workspace` volume, and on the direct path, where `cma-dispatcher` creates each CMA session's Sandbox itself, the template keeps it. The preflight then judges the volume by its source. One backed by a persistentVolumeClaim passes. One with any other source draws a warning that a suspend discards `/workspace`, and the warning stands even when a workspace claim size is configured.